**Q: I allowlisted the tunnel's public hostname in my MCP server's host check, since that's what the connector calls. Status 421 persists. What am I missing?**

The server is checking a different value. Through a Claude Enterprise MCP tunnel, the `Host` header carries the host and port of the route's internal URL, for example `docs-mcp.example.corp:8080`. When that pair isn't among the server's allowed hosts, the server refuses the header and answers 421. The tunnel's proxy returns that response unchanged and logs `request completed` with status 421. Add the internal host together with its port to the server's allowed hosts. On a research preview tunnel, this guidance assumes release 3.0.0 or later.